**Q: I'm new to writing Claude Code plugins and want to see how real ones store per-project settings. Is there a worked example anywhere?**

Yes. The plugin-dev toolkit in the GitHub repository anthropics/claude-plugins-official has a skill called plugin-settings, and that skill includes a reference file named `real-world-examples.md`. It analyzes two production Claude Code plugins, multi-agent-swarm and ralph-loop, and how each uses the `.claude/plugin-name.local.md` pattern. In that pattern, the settings live in a markdown file: YAML frontmatter at the top holds configuration, and the markdown body below it holds text such as a task or a prompt. In multi-agent-swarm the body is the agent's task assignment, while in ralph-loop it is the prompt that gets looped.